**Checking whether skills and connectors are catching on**

*We set up a handful of skills and connectors for our Claude Enterprise org last quarter and have no idea if anyone touches them. Also curious how many invites are still unaccepted.*

Both answers come from the Claude Enterprise Analytics API. For the first, it offers adoption breakdowns covering skills and connectors, along with classic projects and the new projects experience.

For the second, look at the activity summaries. These are organization-level figures that include pending invites, seat counts, and daily, weekly and monthly active users. Putting active users next to seat counts shows how much of your organization is using Claude.

Engagement and adoption data like this is available on all Enterprise plans, and requests use an Analytics API key created in claude.ai.